**Why was my "delegate to a subagent" prompt flagged during a model upgrade?**

*It has worked fine for months. I ran `/claude-api migrate` and it called out that prompt, plus one telling Claude to keep answers short.*

A prompt that worked on your old model might behave differently on the target model, and the migration points out the likely candidates. The `claude-api` skill calls this step prompt-behavior tuning, and it flags four kinds of prompt:

1. length-control prompts
2. tool-triggering prompts
3. subagent prompts
4. instruction-following prompts

Your delegation prompt belongs to the third kind and the short-answers prompt to the first. A flag means the behavior might shift, so try both on the new model. Prompts that control length also typically appear on the checklist of items to verify yourself, which the skill gives at the end.